Rakuten's agents closed issues roughly 10x faster across every domain, according to Anthropic's July 2026 article about the company. The number of tasks the organization took on kept rising, however, and human judgment became the new constraint. Adding more agents does not add judgment, so the faster the agents ran, the more Rakuten's progress depended on a person closing the loop.